Two numbers belong on the calendar of a team that made the certificate authority (CA) for its Claude Enterprise MCP tunnel and gave it to the setup component: 1825 and 90. The first is the CA's lifetime in days, or 5 years. The second is a margin, because the replacement must happen more than 90 days ahead of expiry. Both figures apply to the certificate option "Your own CA".